"Launch ≠ enablement" and "first-impression failure" are two pitfalls of a Claude rollout. The first is the belief that IT flipping the switch and sending an email counts as a rollout; the effort should be treated as a program that requires change management. The second describes unguided experimentation, which underwhelms new users. Its remedy is to curate starter use cases per role and have champions, the departmental adopters who lead enablement, run the first sessions.